Dana runs a small catering business and asks Claude several times a week to check order status on her wholesale supplier's website. Each time, the job stalls at the login screen, and she has to find her username and password and type them in again. She wonders whether Claude could handle that step itself.

Saved logins are the Claude feature built for this. Dana can store the supplier site's username and password so that Claude signs in for her whenever it works in its browser. Availability is limited for now: saved logins are in beta, and the rollout is gradual, covering Pro, Max, and Ultra plans in the US. Dana is a US subscriber on the Max plan, so she is in the eligible group, although a gradual rollout means the feature may not have reached her account yet.